**Q: Our MCP server's sign-in provider supports dynamic client registration. Which auth option should I use for a Claude for Government connector, and where do the tokens end up?**

Choose **OAuth (members sign in)**. It is meant for a Model Context Protocol (MCP) server whose sign-in provider lets apps register themselves, which is what dynamic client registration means. Each member signs in the first time they use the connector, and their tokens stay on their own machine. One limit applies: this option stores no secret, so members can't connect if the provider requires a client secret. For a provider that has you create an app and copy its client ID, use **OAuth (pre-registered app)** instead.